`postMessage()` in the Zoom Apps SDK carries one-to-one messages between the instances of a Zoom App, meaning its main client instance and its meeting instance. The Zoom plugin's zoom-apps-sdk skill, in Anthropic's knowledge-work-plugins repository, lists this among its important notes: "Messages are one-to-one (not broadcast to all participants)". A message sent with it does not go out to everyone in the meeting.